# How to prepare the Slack app for the Claude Managed Agents bridge

These steps cover the Slack side of the `managed-agents/slack` quickstart in Anthropic's claude-quickstarts repository, a bridge server that answers @mentions with a Claude Managed Agent.

**1. Get a sandbox.** The quickstart recommends a Slack Developer Program sandbox instead of your company workspace. It is a free Enterprise Grid org with admin rights and fake users and channels, found under Developer Program → Sandboxes; it is not the "agent quickstart". Join the program, activate by email and accept the ToS. Click **Provision Sandbox** on the dashboard, choose empty or pre-loaded, and click again. Finish setup from the email invite, which makes you Primary Org Owner, then name the org, create at least one workspace, and create the app against that workspace.

**2. Add the scope and install.** Under OAuth & Permissions → Bot Token Scopes, add `app_mentions:read`, then click Install/Reinstall to Workspace. The Bot User OAuth Token, prefixed `xoxb-`, exists only after both actions. Copy that token, since `chat.postMessage` needs it. The `xapp-` App-Level Token under Basic Information serves only the Socket Mode WebSocket and gives `invalid_auth` here.

**3. Start the bridge.**

```bash
bun run dev
```

This comes before the next step because saving a Request URL makes Slack send a `url_verification` POST at once. With nothing listening on the tunnel, Slack says "Your URL didn't respond" and refuses to save.

**4. Subscribe to the event.** On the Event Subscriptions page, toggle it On, paste the Request URL, and add `app_mention` under "Subscribe to bot events." The scope from step 2 only permits the app to see mentions. Skipping this page means no deliveries and no error message anywhere.